**Decision guide: removing something from a Zoom webinar**

Several Zoom Meetings API endpoints use DELETE on webinar resources, and the path decides what is removed. This guide follows the Meetings endpoint reference in the partner-built Zoom plugin of Anthropic's knowledge-work-plugins repository.

*Is it one panelist or all of them?* The two calls differ by one path segment:

```
DELETE /webinars/{webinarId}/panelists/{panelistId}
DELETE /webinars/{webinarId}/panelists
```

The first, `webinarPanelistDelete`, removes a single panelist. The second, `webinarPanelistsDelete`, removes all panelists. That collection path also lists panelists with GET (`webinarPanelists`) and adds them with POST (`webinarPanelistCreate`).

*Is it a registrant?* Use `DELETE /webinars/{webinarId}/registrants/{registrantId}` (`deleteWebinarRegistrant`). GET on the same path fetches that registrant (`webinarRegistrantGet`). The collection path `/webinars/{webinarId}/registrants` is listed with GET (`webinarRegistrants`) and POST (`webinarRegistrantCreate`) only, and batch registration is a POST to `/webinars/{webinarId}/batch_registrants` (`addBatchWebinarRegistrants`).

*Is it a poll?* Delete it at `/webinars/{webinarId}/polls/{pollId}` (`webinarPollDelete`). If it needs a change instead, the same path takes PUT (`webinarPollUpdate`), and GET retrieves it. The path `/webinars/{webinarId}/polls` lists polls (`webinarPolls`) and creates them (`webinarPollCreate`).

*Is it the survey?* Send DELETE to `/webinars/{webinarId}/survey` (`webinarSurveyDelete`), a path with no survey identifier. GET reads the survey there, and PATCH updates it (`webinarSurveyUpdate`).

*Is it a chat message in a live webinar?* The prefix changes from `/webinars` to `/live_webinars`, and the call is `DELETE /live_webinars/{webinarId}/chat/messages/{messageId}` (`deleteWebinarChatMessageById`).